**No workspaces: what a refusal's token is tied to**

Workspaces do not exist on Claude Models on Google Cloud (Google managed) or on Amazon Bedrock, bedrock-runtime included. When a refused Claude request on one of them returns a token for a credited retry, that token therefore belongs to the caller identity that made the request. Send the retry with the same credentials as the refused request. This binding applies to the fallback credit token, part of the fallback credit beta (`fallback-credit-2026-07-01`).